A developer whose Android app has to enter Zoom meetings faces two cases: joining as an attendee and starting the meeting as its host. Ordered steps for both cases, followed by guardrails, appear in an example file within the Meeting SDK skill of the partner-built Zoom plugin for Claude, in the GitHub repository anthropics/knowledge-work-plugins. That file is titled Android Join/Start Pattern.